**Q: I'm curious what I'll actually see at the end of modernize-verify. If Claude disagrees with a harsh verdict, can it adjust it?**

It is told not to. After building the proof pack, the script-generated verification record, the Code Modernization plugin's `modernize-verify` command has Claude show you the verdict per module and the reasons word for word. You also get the P0 rule table for a rewrite, any folder listed as test tooling (which is not judged), what the proof does not prove, and the blank sign-off block.

Claude must not soften a reason or change a verdict. If it thinks a rule is wrong, the command has it say so and leave the file as it is.